**Claude via AWS AI Factories: an overview**

Claude via AWS AI Factories is a way for enterprises to run Anthropic's Claude models in their own data center. Anthropic announced its availability as a dedicated deployment that AWS builds and operates. The infrastructure sits on the customer's premises, but the customer does not build it or run it.

An AWS AI Factory depends on a division of labor. The facility comes from the customer, who provides data center space, power, and cooling. AWS supplies the deployment and holds it to the same security and operational standards as any AWS Region. A deployment housed in a customer's building is therefore held to the standard that AWS applies in its own Regions.

Inside the AI Factory, Claude is served through Amazon Bedrock. Inference, the step in which the model takes a prompt and produces a response, runs entirely on AI infrastructure in the customer's data center. Both sides of an exchange with Claude remain on premises as a result: the inputs sent to the model and the outputs that it returns.

Three parties take part in the arrangement. Anthropic makes the Claude models, AWS builds and operates the deployment and serves Claude through Bedrock, and the customer hosts it. Two of these companies also have a financial tie, which Anthropic disclosed in a footnote to its announcement: "Amazon is an investor in Anthropic."